A newsroom fact-checker is asked to verify a line claiming that AI answers backed by current web pages and linked references are a recent idea. He wants to know who did it earliest and when. According to Anthropic's customer story, You.com became the first to connect a large language model (LLM) to live web access in December 2022. That connection gave users up-to-date, verifiable responses with citations. It followed You.com's 2021 step of integrating LLMs into a search context, which began with code generation for developer queries. The fact-checker can cite December 2022 as the date and should attribute the claim of being first to Anthropic's story about You.com, which is an Anthropic customer using Claude.